Images and videos get indexed by Anthropic's search partners only when the partners' bots have permission to crawl them. A site owner who wants pictures or video files kept away from Claude web search can therefore withdraw that permission. The tool for doing so is robots.txt: write rules that block the media files, and the bots are kept from accessing them. This approach is specified for images and video.